**Worked example: costing Claude Code per developer and per plan**

The Claude Code ROI guide in Anthropic's claude-code-monitoring-guide repository uses the metric `claude_code.cost.usage` (session cost in USD) for two calculations. The team and figures below are hypothetical, while the formulas and plan prices are the guide's.

*Unit costs for one developer.* The guide's pseudocode keys everything on the account ID:

```
developerId = user.account_uuid
totalCost = sum(claude_code.cost.usage) by (developerId)
prCount = sum(claude_code.pull_request.count) by (developerId)
commitCount = sum(claude_code.commit.count) by (developerId)
linesAdded = sum(claude_code.lines_of_code.count{type="added"}) by (developerId)
avgCostPerCommit = totalCost / commitCount
avgCostPerLine = totalCost / linesAdded
```

A developer with $60 of cost, 30 commits and 3,000 added lines comes out at $2.00 per commit and $0.02 per line.

*Plan costs for the team.* To test a move from pay-as-you-go to subscriptions, the pseudocode first sums `claude_code.cost.usage` over the last 30 days. Suppose that total is $1,300. Active users are the distinct `user.account_uuid` values with `claude_code.session.count > 0`; suppose there are ten. At the guide's per-user prices, Claude Pro ($20/month, 1x capacity) projects to $200, Claude Max 5x ($100/month) to $1,000, and Claude Max 20x ($200/month) to $2,000.

Price alone does not pick the tier, because capacity matters too. The pseudocode derives average tokens per user per month from `claude_code.token.usage` and counts the users whose figure is above the Pro tier limit:

```
usersExceedingProTier = count(users where avgTokensPerUserPerMonth > proTierLimit)
subscriptionSavings = currentMonthlyCost - recommendedTierCost
```

If that check led the team to Max 5x, projected savings would be $1,300 minus $1,000, or $300. Choosing Max 20x would give minus $700, which is an additional expense.